An operations lead at a retail chain attached a new skill to Claude in a Slack channel this morning, and by lunch she wants to check whether it is being run. She also wonders whether she needs to ask an administrator to pull the numbers for her.

For the Skills view in Claude Tag analytics, announced in beta on October 26, 2026, Anthropic states two conditions. Anyone who can view the organization's Analytics dashboard can open it, so if she already has that access she can look for herself. The view refreshes once a day, so runs from this morning may not appear at lunch, and she should check again after the daily refresh.